**Q: The commerce-agents web layer has a little activity line while a tool is running. Where do those words come from, and do they get passed to the tool?**

They come from a `status` argument. In anthropics/commerce-agents, every tool that is not a presentation tool may take `status` first (`with_status` in `commerce_common/execution.py`). It holds a few words for the person waiting. The field itself is bare, and the prompt describes it once through `status_rule`. The words do not reach the tool, because the executor drops the argument before the call runs. The runtime emits it as the `label` of the `tool_call` event, and the web layer shows that label as the activity line. The MCP servers build their tools without this argument.